Some agentic workflows built on Claude never use the raw pages that web fetch retrieves during code execution. For them, the Claude API can leave out each nested pair, the `server_tool_use` block and its result block, provided a code execution call consumed the result and completed in that response. To request this on `web_fetch_20260318` or a later version, set `response_inclusion` to `"excluded"`: `{"type": "web_fetch_20260318", "name": "web_fetch", "response_inclusion": "excluded"}`.